Yuki has reviewed her Microsoft Intune app-protection policy twice, yet staff at her media agency are still signed out right after signing in to Claude for Intune, the managed version of Claude for iOS on Enterprise plans. The less common cause is missing admin consent in Microsoft Entra, which every organization needs and which employee sign-ins don't grant.

A tenant admin grants it by opening this URL, with {organization} replaced by the tenant ID or domain:

```
https://login.microsoftonline.com/{organization}/adminconsent?client_id=bb747f0e-002b-4882-9960-916fe00a2b90
```

To confirm, Yuki opens Enterprise applications in the Microsoft Entra admin center, chooses "Claude for Intune (Public)," and selects Permissions. The "Admin consent" tab should list "Microsoft Mobile Application Management." Once consent is granted, one step remains for staff: Yuki asks them to delete Claude for Intune, reinstall it, and sign in again.